A Code session started inside Claude Desktop is not counted as Claude Desktop usage in Claude for Government analytics. Such sessions run on Claude Code, so they land in the Claude Code row alongside the standalone command-line tool, while Chat and Cowork activity share a single Claude Desktop row. These rows make up the By product table on the Analytics page. To see which models were used in the chosen window, read the By model table instead.